A saved `/workspace` tarball from a self-hosted Claude Managed Agents session holds files that an agent wrote, which makes it untrusted input. List its contents first and confirm that the files you expect are present:

```bash
tar -tf "workspace-$session.tar"
```

Extract it only into an empty directory. Keep `git` from running in that directory, both when you would type the command yourself and when an editor or a shell prompt would call it for you.